Code Mode in Claude Code, whose code makes tool calls, became available in sessions with OpenTelemetry tracing switched on as of version 2.1.333 (November 30, 2026). The release also changed what the tracing records for it: every tool call made by Code Mode's code was given spans of its own.